Every time a session gets reviewed on a self-hosted Claude Managed Agents server, a call goes out to Claude Haiku 5.5. A developer who wonders why these reviews carry a usage cost can trace it to those calls: reviewing a session means using the model, and model calls are billed. The feature that reviews sessions this way, by calling Claude Haiku 5.5, is named risk detection.